**Questions and answers: reading Skills API paths on Claude Platform**

*How large is the Skills API?*
It has eight operations. Skills can be created, listed, retrieved and deleted, and the versions of a skill support those same four actions. Every path begins with `/v1/skills`.

*Which request shows the skills when I have no ID yet?*
List Skills, which is `GET /v1/skills`. It addresses the collection as a whole, so the path carries no placeholder.

*Is there a top-level path for versions?*
All four version operations are nested beneath a skill, because versions are a sub-resource of a skill. Each of their paths starts with `/v1/skills/{id}/versions`, where `{id}` is the skill ID, a value like `skill_abc123`.

*My skill's content has changed. What adds a new version?*
Create Version: send `POST /v1/skills/{id}/versions` with the existing skill's ID in the path.

*That path looks the same as the one for listing versions. Is it?*
Yes, and the HTTP method selects the operation. For a skill with the ID `skill_abc123`:

```
POST /v1/skills/skill_abc123/versions
GET  /v1/skills/skill_abc123/versions
```

The first line is Create Version, and the second is List Versions, which lists the versions of that one skill.

*How do the two list operations differ?*
They differ in scope. `GET /v1/skills` lists skills, while `GET /v1/skills/{id}/versions` lists the versions that belong to the skill named by `{id}`.